**Four places to look for recurring notebook problems**

When Claude audits a Cookbook notebook, it is told to flag common anti-patterns, meaning recurring practices to avoid, in four areas. Those areas are conclusion, code presentation, setup, and introduction. Detailed examples of good and bad practice are kept in `style_guide.md`, which Claude is told to refer to. The instruction belongs to the cookbook-audit skill, found at `.claude/skills/cookbook-audit/SKILL.md` in the anthropics/claude-cookbooks GitHub repository.